Someone who wants to build and manage ElevenAgents voice agents from inside a Claude conversation can do so by linking Claude to their ElevenLabs workspace. Signing in with ElevenLabs is the required first step. The link comes from the ElevenLabs plugin, which is listed in the Claude marketplace at claude.com/marketplace/plugins/elevenlabs with an "Add to Claude" button.